**Scenario with questions: clearing a case that includes a Managed Agents message**

An Enterprise Frontier Safeguards (beta) Safety Case, a request from Anthropic to investigate messages, lists several of them. The Transcript (readable copy) of one contains `"model": "claude-managed-agents"` inside `request`. The team investigates and finds nothing wrong.

**1. `request.metadata.user_id` starts with `sesn_` and matches no customer. Is the file damaged?**
No. The message came from a Claude Managed Agents session, and for those the field holds the session's ID in place of your own user ID. A `null` in `response` is expected too.

**2. Can a script extract details from `request.messages`?**
It shouldn't. For these messages the field is placeholder text, and its wording can change.

**3. The team drafts this response file. Is it valid?**

```json
{
  "schema_version": 1,
  "case_id": "rvc_01Hq3Zt8KpWv5NcR2yLbXs7D",
  "submitted_at": "2026-11-25T16:02:10Z",
  "determination": "no_violation",
  "policy_categories": [],
  "verdicts": null
}
```

One line fails. `verdicts` is optional but can never be `null`, so delete it or supply a list. The rest is correct: the version is the number `1`, the ISO 8601 time carries an offset, and `no_violation` allows `policy_categories` to be empty or absent.

**4. May the team record a verdict for just one message?**
Yes, because the list doesn't need to cover every message:

```json
"verdicts": [
  { "item_id": "msg_01XFDUDYJgAACzvnptvVoYEL", "determination": "no_violation" }
]
```

The `item_id` has to belong to this case and appear only once. An entry's optional `policy_category` goes with `violation`. The top-level `determination` continues to speak for the case as a whole.